Several machines at a publishing house pull jobs from the same self-hosted sandbox environment. Lena, the administrator, is reviewing how a polling request says which machine sent it, and what Anthropic does with that label.

The Claude API's beta Poll for Work endpoint accepts an optional string header, `Anthropic-Worker-ID`, that uniquely identifies the particular worker doing the polling. It is used to track aggregated work metrics at the environment level in Console.

```bash
curl https://api.anthropic.com/v1/environments/$ENVIRONMENT_ID/work/poll \
    -H 'anthropic-version: 2026-10-21' \
    -H 'anthropic-beta: managed-agents-2026-04-01' \
    -H 'Anthropic-Worker-ID: worker-a' \
    -H "Authorization: Bearer $ANTHROPIC_API_KEY"
```

Here `worker-a` is a made-up label, and each worker would need its own unique value. Lena does not have to issue these requests by hand, because the pre-built environment worker in the SDKs and CLI calls the endpoint automatically.